**Q: How is the implied valuation on a transaction comps slide derived, and does it need a caveat?**

A: Under the content mapping reference of the pitch-deck skill, part of the Pitch Agent plugin in Anthropic's anthropics/financial-services repository, the implied valuation comes from applying the transaction multiples to the subject company's metrics. The multiples are EV/Revenue and EV/EBITDA, with EV meaning enterprise value. The subject company's metrics are therefore listed among the data that a transaction comparables slide typically needs. The figure does need a caveat. One of the reference's verification questions is "Is implied valuation clearly labeled as illustrative?", so the slide should carry that label clearly.